A user who starts a Westlaw Deep Research run through Claude is meant to see two things at the outset: a notice that deep research is underway, and a brief restatement of the legal question in natural, professional language. The user is not meant to see the `conversation_id`, the identifier that comes back from the start call and that Claude keeps for subsequent calls. These instructions to Claude come from the `cocounsel-legal:deep-research` skill, part of the CoCounsel Legal plugin in the anthropics/claude-for-legal GitHub repository.